**`/.well-known/oauth-protected-resource` probing in Claude**

`/.well-known/oauth-protected-resource` is the path family that Claude probes on a remote MCP server's origin when the server's `401` response has no `resource_metadata` pointer. Claude is looking for the protected resource metadata, which names the authorization server, and it tries two locations in order:

```text
/.well-known/oauth-protected-resource/<your-mcp-path>
/.well-known/oauth-protected-resource
```

Developers should treat this as a fallback, because it works only when the hosting platform serves `/.well-known/*` paths.